"It feels slow" is all the feedback a freelancer has about the meal-kit substitution assistant he built on the Claude API. He assumes hard numbers mean paying for a benchmark, but his server already records when each call started and finished, and it stores the `usage` object for each call.

Those records are the cheapest source of real latency numbers he has. They describe calls that already happened, so reading them adds no API charge. The method is to take the per-call timestamps and the `usage` objects, which hold the token counts, and roll them up per task. Here a task is one customer's substitution request, however many model calls it took. One limit applies later: latency varies with traffic load and time of day, so a change is timed beside the current setup in the same run, never against these older logged numbers.